Lena runs desktop support for a research group. One Linux server won't let anyone continue saved conversations, and she has been guessing at settings one by one.

Claude Desktop logs why resume accepts or refuses an SSH host that runs Linux or macOS. On the user's device, she opens `main.log` in the logs directory and finds the newest line that contains:

```text
[SSH] Whether conversations on <host> may be resumed here:
```

Before Claude Desktop 18.19841.0, the line to look for is:

```text
[SSH] Whether Claude Code on <host> goes to Amazon Bedrock and is held to it:
```

The line's last word gives the result. `bound` means that the host qualifies. Other endings, such as `other_provider` or `timed_out`, tell her what stands in the way.